**Got approved for an Anthropic program. We run on Amazon Bedrock. What do I connect?**

The AWS account. Anthropic's linked cloud accounts feature works on AWS accounts, Google Cloud projects, and Azure subscriptions, and Amazon Bedrock falls under the AWS account link. You enter the account's ID in the Verification Portal, where organizations request Anthropic's programs, and an admin of the account runs a short setup that the portal checks.

Two offerings take a different route. For Enterprise Frontier Safeguards (EFS) or zero data retention (ZDR) on Amazon Bedrock, start the link from AWS instead. If the ZDR is for your company's own use, ask your Anthropic account team how to start. Contact that team first, too, if the account already has ZDR or a data retention exemption.